A chess-commentary tool on the Claude API scored slightly higher after its latest prompt edit. The developer put the new number in bold and tucked the uncertainty into a footnote, and a club organiser read it as a clear win.

For eval hillclimbs on Claude Platform, which score one round of changes after another, a results page beyond `report.html` states noise in plain words. Noise here means score variation too small to show a real difference. The interval, or the phrase "within noise", goes right beside the score it qualifies, not in a footnote. Colour and bold are reserved for changes that clear noise. The chess edit does not clear it, so its score returns to plain type with "within noise" printed next to it.